**Removing a plugin marketplace at a chosen scope**

Choosing among the `user`, `project` and `local` scopes when removing a plugin marketplace became possible in Claude Code on May 27, 2026. The 2.1.152 release brought removal in line with `marketplace add`, `install` and `uninstall` by making the `--scope` flag valid on `claude plugin marketplace remove`.